Planning to swap buckets later? On Claude Platform on AWS, a workspace using the Enterprise Frontier Safeguards beta can move to a different bucket only after you ask your Anthropic account team. A bucket that a workspace has used is bound to that organization, a link best regarded as permanent, and its storage destination can't be removed. Emptying the saved choice isn't available either for as long as the workspace is on EFS, which is how **Safety Case and Transcript storage** behaves after saving.